**Typo in a session's name on Claude Managed Agents. Recreate it, or is there a rename?**

Keep the session and update it. UpdateSession can change both `title` and `metadata` after creation, and it is a `POST` to the session's own path:

```
POST /v1/sessions/{session_id}
anthropic-beta: managed-agents-2026-04-01

{"title": "Invoice cleanup"}
```

The `anthropic-beta` header is there because Managed Agents is in beta; the request also needs `anthropic-version` and your API key. From Python or TypeScript, call `client.beta.sessions.update`, and from Go, `client.Beta.Sessions.Update`. Don't include `vault_ids` in the same body, since that field is create-only and is rejected on update.